**Will my health-check output change once `getBaseUrl()` is replaced?**

*Our Java app has a status page that prints `getBaseUrl()` from the `AnthropicBackend`. I hear that method won't survive the SDK upgrade, and I'd like to know whether the printed URL shifts.*

The method goes away, but the output stays the same. `AnthropicBackend.getBaseUrl()` is removed in the Claude API Java SDK release for API version `2026-10-21`, and `baseUrl()` returns the same value that the old getter did. Renaming each call is the whole fix:

```java
// Before
backend.getBaseUrl();

// After
backend.baseUrl();
```

If you also use `FoundryBackend`, its `getBaseUrl()` is removed as well. Its `baseUrl()` returns the URL that requests go to, which ends in `/anthropic`.